The Dext connector for Claude has Capacity features that report on time spent within an accounting or bookkeeping firm. Time can be viewed in three ways: by client, by colleague, or across the team. The connector's marketplace listing gives a related example question, "where did the team's time actually go last month?"